Amara is building a study helper for geography students on the Claude API and wants Claude to reach an outside service. She scanned the example servers that Anthropic lists, found nothing that matched, and began planning her own integration from scratch.

The examples are not the full range. They show remote MCP servers, which provide remote access to services and tools through the MCP protocol and connect through the Anthropic MCP connector API. Hundreds more MCP servers can be found on GitHub at https://github.com/modelcontextprotocol/servers.

Amara can browse that repository before writing anything herself. If she finds a remote MCP server that suits the study helper, she should review its security practices and terms and connect only if she trusts it. Then she reads its documentation, gathers the necessary authentication credentials, and follows its server-specific connection instructions.